Novelists using a manuscript-editing app mostly reply within a minute, but now and then one stops to rewrite a scene. The developer already caches the conversation and must choose how long the cached text should live.

The prompt cache has a 5-minute and a 1-hour duration, and the deciding number is the share of turns that follow a pause long enough to outlast the 5-minute cache. In Anthropic's 20-issue triage measurement (August and September 2026), the median break-even share was about 3.3% of turns on Claude Sonnet 5, 3.1% to 3.2% on Claude Opus 5.5, and about 3.1% on Claude Sonnet 5.5.

The developer should count the gaps between requests in the logs. Below roughly 1 paused turn in 30, the 5-minute setting is the cheaper one; above it, the 1-hour setting is. These are medians of per-session figures, each computed from that session's context sizes.